An analytics startup turns plain questions into SQL with the Claude API and has many setups to try. Running each over the full eval is too expensive, so the developer has been glancing at a few outputs and dropping whatever looks weak.

A measured latency search, which compares many changes on an eval in stages, replaces the glance with its fourth decision rule. That rule names the test for what counts as a difference in seconds between two versions. For the quick first pass over the configurations (combinations of model, effort and thinking), it also fixes two things: the subset of tasks, and how far under the quality bar a configuration must fall to be dropped. An example margin is the quality noise, measured by running the current setup twice, plus a few points.